# Briefing: the web-artifacts-builder skill

**What it is.** Anthropic described web-artifacts-builder on November 12, 2025, in "Improving frontend design through Skills." It is a skill, meaning a set of instructions and resources that Claude loads when a task calls for them. It targets artifacts, the interactive and editable content that Claude shows beside a chat in claude.ai.

**Rationale.** The team compared Claude's position to that of a human developer allowed to write only HTML/CSS/JS in a single file, who could be expected to create only very basic frontends. It hypothesized that instructions to use richer tooling would yield more impressive artifacts.

**Mechanism.** Drawing on Claude's ability to use a computer, the skill guides it toward multiple files and technologies like React, Tailwind CSS and shadcn/ui. Scripts handle two jobs. One is efficient setup of a basic React repo. The other is bundling with Parcel after editing is finished, so the output meets the single-HTML-file requirement for artifacts. Anthropic counts this among the core benefits of skills, because scripted boilerplate lets Claude use fewer tokens with greater reliability and performance.

**Reported results.** Asked for a whiteboard app without the skill, Claude output a very basic interface. With the skill, the app was much cleaner and included drawing different shapes and text. A task manager that had been functional but very minimal gained a "Create New Task" form where users set a Category and Due Date.

**Related resources.** The same article directed developers to Anthropic's frontend design cookbook, to the then-new frontend design plugin in Claude Code, and to skill-creator for making their own frontend skills.